**I'm debugging a Managed Agents workflow run and can't find the workflow's code or each agent's return value in the events. Am I filtering wrong?**

Your filter probably isn't the problem, since those items aren't shown to clients. In Claude Managed Agents (dynamic workflows, beta), the workflow is a program the agent writes to run many agents in threads, and three things stay out of your view:

- the workflow's code
- the tool calls the agent makes to start and manage runs
- the result that each thread hands back to the workflow

For the first, you can ask the agent for the workflow. To track progress, use events such as `workflow_run.phase_started`, `workflow_run.phase_ended` and `workflow_run.status_ended`.